A stack built from `docker-compose.yml` plus another file such as `docker-compose.egress.yml` needs some terminal setup before you run rollback commands for self-hosted Claude Managed Agents on Docker Compose. All the files go in one variable, with the base file and any `docker-compose.override.yml` included:

```bash
export COMPOSE_FILE=docker-compose.yml:docker-compose.egress.yml
```

If you gave the stack its own project name, that name also has to be exported, under the variable `COMPOSE_PROJECT_NAME`.